**Which role does this service account have in this workspace?**

To answer that question with the Claude API, request the membership record for the service account and workspace in question:

```
GET /v1/organizations/workspaces/{workspace_id}/service_accounts/{service_account_id}
```

The record that comes back carries the role, for example `workspace_admin`, in its `workspace_role` field. Use an `org:admin` OAuth access token, as Admin API keys are not accepted here. The call is the Get Service Account Workspace Member endpoint in the beta organization API.